**Using event IDs as primary keys: will interrupts cause trouble?**

*I store Claude Managed Agents session events in a table keyed on the event ID and look them up that way when troubleshooting. Any event type where this breaks?*

Interrupts can break it. In the current implementation a `user.interrupt` event may have an empty ID, so a lookup by ID isn't dependable for it. Locate an interrupt by its `processed_at` timestamp together with the IDs of the events around it, and let your schema tolerate the blank value. One kind of interrupt can't be found by any method: when it is sent while the session is paused at its budget cap, it is never persisted, so there is no row to store and nothing to search for.